Once an Owner has handed over the ID and domain of a Claude Enterprise MCP tunnel, the engineer writes them down for Helm along with the routes. Tokens stay out: `connectTokenSecret` and `setupTokenSecret` contain only Secret names. All of this lives in `values.yaml`, which belongs in a fresh directory whenever an earlier install stays in place and must retain its files.

```yaml
tunnel:
  id: tnl_01...
  domain: abc123.tunnel.anthropic.com
  connectTokenSecret: tunnel-connect
certificates:
  setupTokenSecret: tunnel-setup
gateway:
  config:
    routes:
      docs: http://docs-mcp.example.corp:8080
      search: http://10.0.12.7:9000
```